**Q: My understanding is that in the Claude Code Migration Kit, Claude can propose the rulebook rule that points to the gap inventory, but I have to apply it myself. Is that correct?**

Yes. The gap inventory prompt has Claude put the inventory, the table of decisions that the rulebook's defaults won't cover, at a fixed, committed path. Claude then queues a rulebook rule that delegates those decisions to the inventory by path. The rule is needed because the rulebook is how every implementer finds out that the inventory exists. Applying it is the human's job: the prompt, written in the human's voice, says the rule is "applied by me with the first amendment batch, never by you."